An engineering director at a logistics company has been collecting usage numbers from her team's AI coding tool for a month, and she has a meeting with finance soon. She wants to know which business questions those numbers can actually answer.

"A quickstart to measuring the return on your Claude Code investment," written by Kashyap Coimbatore Murali and kept in Anthropic's claude-code-monitoring-guide GitHub repository, works through five sample questions with pseudocode over Claude Code telemetry. They ask what the ROI on Claude Code is per developer, how developer tenure correlates with effective usage, whether to switch from pay-as-you-go to subscription plans, where developers get stuck, and how Claude Code affects MTTR (average resolution time) for bug fixes. The queries are sketches to adapt, and the guide notes that its metrics and examples come from limited sample data and hypothetical scenarios.